**Either the whole file or a reason for its absence (Inference hooks, Python)**

An upload covered by an Inference hooks file check (beta, Claude Enterprise) reaches the AI security server either complete, exactly as the upload route received it and encoded in padded RFC 4648 section 4 base64, or absent with an explanation. The explanation is `not_enabled` when the organization hasn't turned content on, `not_supported` when the route sends none, and `null` otherwise. Both cases live in `file.content` of the parsed request body, here `frame`:

```python
import base64

content = frame["file"]["content"]
if content["type"] == "base64":
    raw = base64.b64decode(content["data"])
elif content["type"] == "not_sent":
    reason = content["reason"]
```